No warning under the **Environment** field means you can move on when adding a server from an MCP tunnel (Claude Platform, research preview) to a Claude Managed Agents session. If the Claude Console's Create session dialog box instead warns that the environment blocks MCP servers, permit the tunneled host. Take it from the **Resolves to** line, for instance `wiki.abcd1234.tunnel.anthropic.com`, and click **Edit environment** to open the environment in a new browser tab. Keep the **Allow MCP servers** checkbox unchecked, as recommended, enter the host in **Allowed hosts** under **Networking**, and click **Save**.